# Worked example: converting Claude Desktop MDM keys to JSON

An administrator manages most Claude Desktop installs through MDM, where settings use flat key names in a plist or the registry. A few machines are not enrolled and need the same settings as JSON, the format for non-MDM users and bootstrap configuration. The MDM values are:

- `chatSessionRetentionDays`, `coworkSessionRetentionDays`, `codeSessionRetentionDays`: 90 each
- `sessionRetentionHold`: false
- `coworkVmIpv6Enabled`: true
- `sshTransport`: `builtin`
- `disableBypassPermissionsMode` and `blockReadsOutsideWorkingDirectories`: true

**Retention.** The three integer retention periods, added in v1.52386.0 (2026-09-10), become `chatDays`, `coworkDays` and `codeDays` inside `sessionRetention`. The boolean that suspends session deletion, from the same release, is renamed `legalHold` there.

**Workspace.** The IPv6 switch for the workspace VM, also from v1.52386.0, drops its `cowork` prefix and becomes `workspace.vmIpv6Enabled`. The two booleans from v1.46388.1 (2026-09-04), which disable bypass permissions mode and block reads outside working directories, keep their names under `workspace`.

**SSH.** The beta `sshTransport` enum (v1.52386.0) chooses the SSH connection engine from `auto`, `system-openssh` and `builtin`, and goes under `codeSurface`. The beta string `sshClientPath` (v1.46388.1), which names the SSH client program, would go there too if it were set.

```json
{
  "sessionRetention": {
    "chatDays": 90,
    "coworkDays": 90,
    "codeDays": 90,
    "legalHold": false
  },
  "workspace": {
    "vmIpv6Enabled": true,
    "disableBypassPermissionsMode": true,
    "blockReadsOutsideWorkingDirectories": true
  },
  "codeSurface": {
    "sshTransport": "builtin"
  }
}
```